The audit checklist in the eval-audit-and-sweep skill, published in Anthropic's `anthropics/cwc-workshops` repository, sorts its checks into four areas. Task design asks whether the questions are right. Harness design asks whether the scaffolding is right. Metrics hygiene asks whether cost and latency are being measured correctly. Grader design asks whether the scoring is right. The checks are written as direct instructions to Claude, which is told to look at the eval's actual code, config and data for each one, not just its README.